**Continue without a limit**, an option on the Linked billing approval page (beta, Claude API), saves no new spend cap for the app. It does not remove limits that already exist. If the customer saved a cap for this app earlier, that cap stays in force; if not, the customer's default cap applies. Until the app is live, separate rules for caps while testing apply instead.